The Twilio plugin for Claude has two stated access properties, which its Claude marketplace listing gives in one sentence: "No sign-in needed, and it only reads documentation." A user therefore does not sign in to use it, and its activity is confined to reading documentation. From Twilio's docs and API specs, Claude finds the right API, parameters and code samples for a question.